**Two alternatives for an RBAC role source in the Claude API**

Two types can stand as an RBAC role source in the Claude API's beta RBAC Roles reference. One is `BetaRBACRoleSourceBuiltIn`, and the other is `BetaRBACRoleSourceCustom`. The reference joins the pair with "or" into a single union type, so any value is one of the two. That combined type is named `BetaRBACRoleSource`.

```
BetaRBACRoleSource = BetaRBACRoleSourceBuiltIn or BetaRBACRoleSourceCustom
```